An intern asked to make two sales charts look like a matched pair needs the exact styling choices. The two revenue charts in Task 4 of the initiating-coverage skill, in Anthropic's anthropics/financial-services repository, are revenue by product and revenue by geography, and they use the same settings. Their four series take the colors #1f77b4, #ff7f0e, #2ca02c and #d62728. The rest of the shared look comes from these lines:

```python
ax.legend(loc='upper left', frameon=False, fontsize=10)
ax.grid(axis='y', alpha=0.3, linestyle='--')
ax.set_axisbelow(True)
ax.spines['top'].set_visible(False)
ax.spines['right'].set_visible(False)
```

The legend sits at upper left with no frame. The grid is dashed, faint at `alpha=0.3`, and applies to the y-axis only; `ax.set_axisbelow(True)` draws it behind the data. Spines are the border lines of the plot, and the top and right ones are hidden.